# Change the scope or remove the person? A decision guide for smart reports delegates in Claude Enterprise

In Claude Enterprise, a smart reports delegate is a member who runs usage reports for a limited scope (specific groups, departments, or cost centers) without admin rights. When that person's job changes, the right action depends on what happened. Each action starts from **Manage access** on the **Analytics > Smart reports** page, which is open to Owners, Primary Owners, and custom roles that hold both the **Analytics** and **Identity & Access** permissions.

| Situation | Action | Result |
|---|---|---|
| The delegate now leads a different team | Change their selections | The new selection replaces the previous scope, and reports they already ran stay available to them |
| The delegate stays but should stop running reports | Click "✕" (**Remove**) on their row | Access ends right away, and a confirmation says they can no longer run reports |
| The delegate is removed from the organization | Usually nothing extra | They can't run reports, and their saved scope is usually removed at the same time |
| The delegate is leaving and your identity provider removes users through SCIM | Remove them in **Manage access** first | Their old scope isn't kept if they're added back later |

Changing selections fits anyone who still needs to report on something. Because the edited selection becomes the whole scope, keep any earlier group selected if the delegate should continue to cover it.

Removal fits people who need no reporting access. For departures handled by SCIM, the order matters: click **Remove** before the identity provider takes the user out of the organization.